Reviewing a vendor contract against a legal team's own positions starts with knowing what the document is, then whether it holds a term that ends the deal, and then how each term compares with the playbook. Those three stages are named Orient (Step 1), Deal-breaker check (Step 2) and Term-by-term comparison (Step 3). The playbook sits in `~/.claude/plugins/config/claude-for-legal/commercial-legal/CLAUDE.md`, and the workflow that begins this way is vendor-agreement-review, a skill in the commercial-legal plugin of Anthropic's anthropics/claude-for-legal GitHub repository.